**Replacing a deprecated Sonnet ID in Python code for Agent Platform**

Finding `claude-sonnet-4@20250514` in code means it calls Claude Sonnet 4, a deprecated model on Claude Models on Google Cloud (Google managed). The other Sonnet IDs carry no date: `claude-sonnet-4-6`, `claude-sonnet-5`, `claude-sonnet-5-5` and `claude-sonnet-5-6` stand for Claude Sonnet 4.6, 5, 5.5 and 5.6. This Python SDK request targets Claude Sonnet 5.5 on the global endpoint:

```python
from anthropic import AnthropicVertex

client = AnthropicVertex(project_id="MY_PROJECT_ID", region="global")

message = client.messages.create(
    model="claude-sonnet-5-5",
    max_tokens=1024,
    messages=[{"role": "user", "content": "Hey Claude!"}],
)
print(message)
```